Two weeks before a demo, a product manager named Greta must decide how her team adds video rooms to a coaching platform. Her users already know Zoom, and they only need messaging, screen sharing and a list of who is present.

The `ui-toolkit/web` skill in the partner-built Zoom plugin for Claude (anthropics/knowledge-work-plugins repository) lists four cases in which it recommends the Zoom Video SDK UI Toolkit, a prebuilt video interface library for the web:

- The developer wants a complete video solution quickly.
- The developer needs Zoom-like UI consistency.
- The developer does not want to build custom video UI.
- The developer needs standard features such as chat, share and participants.

Greta's deadline, her users' familiarity with Zoom and her feature list fit these cases. The toolkit suits them because, by the skill's description, the interface comes ready to use, with layouts, controls and participant management already built.